# Review comments on a team's Claude Code error runbook

A teammate submitted this draft of an internal lookup file for Claude Code messages:

```
Connection closed while thinking                       -> server errors
The model's tool call could not be parsed (retry also failed).  -> server errors
Out of usage credits · waiting for auto-reload         -> add credits now
Couldn't save your login                               -> usage limits
Auto mode's built-in safety check ends by <date>       -> all versions, server errors
```

**Lines 1 and 2.** Both messages belong under automatic retries in the Claude Code error reference. While fixing them, add the related messages `Connection lost before a response was produced`, `Response stalled while thinking` and `Connection lost while your computer was asleep`, which are covered there as well.

**Line 3.** This drops a condition. The message says that Claude Code is waiting for auto-reload, and the guidance is to add usage credits only if the request still fails after that wait. The message that leads straight to adding credits is a different one, `Usage credits ran out before the response was finished.`, and it deserves its own line.

**Line 4.** `Couldn't save your login` is an authentication error. Group it with `Not logged in · Please run /login` and `Sign in again to take your previous account or API key off the config file.`

**Line 5.** Two corrections are needed. The message appears from Claude Code v2.1.348, so "all versions" is wrong, and its topic is server-side classifier review. Its companion, `Starting <date>, auto mode will require server-side safety checks`, shares both the version condition and the topic.